**What can I set on the SSH host itself so Claude Code won't start without a sandbox?**

In the host's Claude Code managed settings, set two values:

* `sandbox.failIfUnavailable` to `true`
* `parentSettingsBehavior` to `"merge"`

Claude Code then doesn't start on a host whose operating system has no sandbox or that lacks a sandbox dependency. The requirement applies together with your Claude Desktop policy, where no server-managed or gateway settings apply. Without `"merge"`, the host's managed settings replace that policy.

These values reach beyond Claude Desktop's SSH remote sessions: `"merge"` applies to every application that starts Claude Code under those settings. Where a sandbox newly starts, a `true` for `sandbox.autoAllowBashIfSandboxed` in a user's, project's, or local settings file also takes effect.